A legal operations lead checks a business summary and finds that it runs over the length limit. The overflow comes entirely from four lines listing approvers who have not yet been routed. He asks whether those lines should be trimmed.

They should not. In the commercial-legal plugin of Anthropic's claude-for-legal repository, the stakeholder-summary skill has a word-count carve-out: the escalation reconciliation block is exempt from the 200-word cap. That block reports how many of the approvers named in a contract review have been routed, and it lists those who have not. The skill treats it as "housekeeping, not narrative."

The carve-out covers only that block. Length discipline still applies to the summary body, where the agreement and its catch are explained, so the body keeps to the cap while the unrouted approvers are listed in full.